`prior-auth-review-skill`, the Prior Authorization Review Skill in Anthropic's GitHub repository anthropics/healthcare, names health insurance payer organizations as its target users. Both its SKILL.md and its README list three kinds: Medicare Advantage, Commercial and Medicaid MCOs. The skill works on the payer's side of prior authorization, reviewing the requests that healthcare providers send in.